# Five mistaken beliefs about MCP tunnels in Claude Enterprise

**"Every 403 during setup has the same cause."** The message decides the fix when the tunnel's setup component gets a 403. `Permission denied` means running setup with a new token, because another API key was stored, or the plan or compliance configuration rules out tunnels. `Tunnel management API is not enabled` goes to the Anthropic account team. With any other message a new token is useless, and the organization's restrictions need checking, for example the IP allowlist and Tenant Restrictions.

**"A 503 spoils the setup token."** The same token works for a later run. Two kinds of 400 have their own fixes as well: one for the organization's configuration needs the account team, and one for a disabled or revoked customer-managed encryption key needs that key turned on again.

**"Token endpoint accepts any URL."** In a Tunnel OAuth configuration, which holds the endpoints that Claude uses for a connector's sign-in, the field refuses everything except a URL under `tunnel.anthropic.com` or on the origin of **Authorization endpoint**.

**"Anyone in the organization can open the Tunnels page."** A missing page in claude.ai's **Organization settings**, or a link that leads to other settings, calls for two checks: Owner status in an Enterprise plan organization, and no compliance configuration that rules out tunnels. If both pass, ask the account team for access. A page limited to archiving and revoking is normal once the organization has lost the use of tunnels.

**"The Helm chart address follows the install's name."** It follows the chart line. After `this release runs chart 2.x, and this is chart 3.x`, staying on chart 2 takes the address with `mcp-tunnel` under any install name, with `tunnel.connectTokenSecret` left out of the values. Chart 3 has `tunnel` in its address and requires the upgrade from research preview with a new `values.yaml`.